**Troubleshooting: thinking blocks in Claude API tool workflows**

**A forced tool call came back with no `thinking` block.** This is expected with adaptive thinking (`thinking: {"type": "adaptive"}`), the mode where Claude determines how much to think. Some models do not accept forced tool use. On those that do, forcing the call bypasses thinking, and the response opens directly with the tool call. Select blocks by `type`, never by position.

**Claude Opus 4.6 does not think between tool calls.** Thinking between calls is known as interleaved thinking. Check whether the request uses manual extended thinking (`type: enabled`). On Claude Opus 4.6 that mode never interleaves, so switch the request to adaptive thinking.

**It is unclear whether `budget_tokens` may be above `max_tokens`.** With manual extended thinking and no interleaving, the budget has to stay below `max_tokens`. Once interleaved thinking is on, a higher budget is allowed, since it counts all thinking blocks across one assistant turn, a full tool-use loop.

**The follow-up request omits the thinking.** This happens when code rebuilds the assistant message from `tool_use` blocks alone. The last assistant message's `thinking` blocks must be returned. In the Python SDK, where `response` is the first reply and `question` is the original user message, build the history this way:

```python
tool_results = [
    {"type": "tool_result", "tool_use_id": block.id, "content": "Current temperature: 72°F"}
    for block in response.content
    if block.type == "tool_use"
]
messages = [
    question,
    {"role": "assistant", "content": response.content},
    {"role": "user", "content": tool_results},
]
```

Pass `messages` to `client.messages.create` with the `model`, `thinking` and `tools` values from the first call.